At bedtime, a parent taps "new story" in an app built on the Claude API and nothing appears until the whole tale is written. The developer has added an animation of a turning page to cover the delay.

Streaming is the fit for a request that someone is watching. Without it, the parent waits for the last piece of output; with it, reading aloud can begin at the first visible output.

One gap can remain. If the model thinks before answering, a streamed response can still open with seconds of nothing, because streaming alone does not fill the thinking phase. That stretch needs separate treatment, either through the `display` field on the thinking configuration, which decides what streams while the model thinks, or through something the app shows itself. The developer measures the change by the time until the parent first sees anything.